The regulatory-legal plugin in Anthropic's claude-for-legal repository tiers its citations by where they came from. A citation retrieved through a connected research tool is tagged with its source and can be traced back. A citation drawn from the model's knowledge or from web search is tagged `[verify]` or `[verify-pinpoint]`, and it should be checked against a primary source before anyone relies on it.